**Testing an MCP server with the version Claude Code requests**

Recent Claude Code releases request MCP version 2026-07-28 from every server and use it where supported, but the MCP Inspector starts on 2025-11-25 unless told otherwise. To match Claude Code, test the server again on the newer version. This starts the Inspector in the browser with a Python server:

```bash
npx @modelcontextprotocol/inspector --protocol-era modern python path/to/server.py
```

In command-line mode, the same addition follows `--cli`. The Inspector calls the 2026-07-28 version "modern", which is why the flag reads `--protocol-era modern`.